**`max_tokens` at `xhigh` or `max` effort when compaction (beta) can run**

`max_tokens` (Java and PHP: `maxTokens`; C# and Go: `MaxTokens`) should be at least 64,000 on a Claude Opus 5.6 request that can compact at `xhigh` or `max` effort. At other effort levels the floor is 16,000. Claude Opus 5.6 writes long compaction summaries, and a low limit can leave one cut off or missing. These are the relevant request fields, with compaction settings omitted:

```json
{
  "model": "claude-opus-5-6",
  "max_tokens": 64000,
  "output_config": { "effort": "xhigh" }
}
```